**Q: I administer our Bloomreach setup. Am I right that a teammate who uses Loomi Connect with Claude can't get at anything beyond their normal access?**

That's right. Access through Loomi Connect, the Claude marketplace plugin for Bloomreach Marketing and Search, follows the user's existing Bloomreach IAM (identity and access management) permissions. Claude can only see and change what the signed-in user is already allowed to.

The limit applies to reading as well as writing. If your teammate's user can't view a given report, Claude can't view it for them, and if the user can't change a Search ranking rule, Claude can't change it either. Each person signs in with Bloomreach SSO (single sign-on), with no separate API keys for Claude.